One consultancy sells the same meeting-minutes tool to clients on different clouds, and its setup guide tells everyone using Claude Haiku 4.5 to enter a name containing `20251001`. A client on Claude Platform on AWS writes back that no such name appears in the model table there.

The guide assumes too much. Whether a Claude model from before the 4.6 generation is listed with a date depends on the platform. Three platforms list these models by an ID without the date:

- Amazon Bedrock (`bedrock-mantle`)
- Claude Platform on AWS
- Microsoft Foundry

On each of them, the platform's own model table holds the ID to use. Amazon Bedrock (`bedrock-runtime`) does include the date, as in `anthropic.claude-haiku-4-5-20251001-v1:0`, so the guide needs separate instructions for `bedrock-mantle` and `bedrock-runtime` instead of a single Bedrock entry.